**Telling the Claude API which user profile to delete**

A string such as `uprof_011CZkZCu8hGbp5mYRQgUmz9` identifies a user profile on the Claude API, and the `uprof_` prefix marks it as a profile ID. To delete that profile, the string is placed as the last segment of the request URL:

```
DELETE /v1/user_profiles/uprof_011CZkZCu8hGbp5mYRQgUmz9
```

That final segment is the `user_profile_id` path parameter of the Delete User Profile endpoint. Stop sending the ID before making the call.